Deep in a comic-shop inventory tool sits one helper that sends hand-built requests through the Claude client and asks for the unparsed HTTP reply back. The rest of the upgrade to the `anthropic` Python SDK 1.x is finished, and this helper still names a class from the old HTTP library.

The helper uses the SDK's low-level methods, `client.get`, `client.post` and their siblings, where `cast_to` names the response type wanted. SDK 1.x runs on `httpx2`, the maintained fork of `httpx`, so the type to name is `httpx2.Response`.

```python
# 0.x
resp = client.get(..., cast_to=httpx.Response)

# 1.x
import httpx2
resp = client.get(..., cast_to=httpx2.Response)
```

Lines that read attributes from `resp` need no change, because `httpx2.Response` has the same attributes as `httpx.Response`. Any annotation or `isinstance` check on `resp` that still says `httpx.Response` gets the same rename.